The Models API on Claude Platform describes every available Claude model in a form that code can read. For each model it returns three things: `max_input_tokens`, `max_tokens` and a `capabilities` object. An application can use these fields to discover programmatically which capabilities a given model supports.